**Q: Our network team needs lead time for tickets. What do I request from them before a new machine can join an MCP tunnel that's already live on Claude Enterprise?**

Ask for two things for the new location: an IP allowlist entry and the required outbound connections. Both are part of the prerequisites, and each cluster or host that you add to an existing tunnel must meet them, even though the tunnel already works elsewhere.

Which prerequisites apply depends on how you deploy. A new cluster has to meet the Helm prerequisites, and a new host has to meet the Docker Compose prerequisites. Complete them first, before deploying the Helm chart or preparing the host's deployment directory. Also confirm that the addition keeps the tunnel at three tunnel clients or fewer across all installs.